A finance analyst is asked how many people touched a particular plugin in March. She adds up thirty-one daily headcounts and gets a figure larger than the whole staff, since anyone active on several days was counted several times.

The field she needs is `distinct_user_count` from the Claude API's beta Get Plugin Usage endpoint, which requires the `read:analytics` scope. For a single day, it counts distinct users with recorded install or invocation activity, and people who only installed the plugin are included. In date-range mode, selected with `starting_date` (inclusive) and `ending_date` (exclusive), it is recomputed as an exact distinct count over the window and is never a sum of per-day values.

```bash
curl "https://api.anthropic.com/v1/organizations/analytics/plugins?starting_date=2026-03-01&ending_date=2026-04-01" \
    -H 'anthropic-version: 2026-10-21' \
    -H "Authorization: Bearer $ANTHROPIC_API_KEY"
```